**We deploy our Claude Enterprise MCP tunnel with Argo CD, under a custom name. Which troubleshooting commands do I copy?**

Use the Helm instructions wherever Argo CD has none of its own; the same goes for `kubectl apply`, including Kustomize. Helm commands assume `values.yaml` and the name `mcp-tunnel`, so if your install has another install name, put that name in place of `mcp-tunnel` in each step and command, including those on linked pages. Docker Compose users run commands in the install's deployment directory. These defaults hold unless a step says otherwise. A research preview tunnel in claude.ai needs release 3.0.0 or later for the checks to apply.